Onboarding instructions are being written at a company that sells a research assistant to engineering consultancies. Client staff ask it whatever they want and get open-ended answers from Claude. The developer's draft says, "No action needed; our approval from Anthropic carries over to you."

That line is wrong. A product whose outside users prompt the model for open-ended responses is a promptable offering, and the vendor's application for Enterprise Frontier Safeguards (EFS, in beta) doesn't cover it. Each customer needs to apply for EFS or for Legacy zero data retention (Legacy ZDR) itself. The exception is a vendor that Anthropic allows to check customer eligibility on its own. The corrected draft should also send clients to the right process: a company applying at a software vendor's request follows "Apply from a vendor's link" instead of the standard application.